Real traffic can still shape an eval for a Claude application when a retention policy applies or the logs hold PII that cannot go into a repository. Each input can be rewritten synthetically, preserving shape and difficulty while replacing identifying content, provided the owner is shown the rewrites first. The owner can instead pull a sample and anonymize it. Or the repository can hold identifiers alone while the runner retrieves the inputs during each eval run, writing nothing sensitive to disk. `/claude-api build-eval` presents these as its three options for such data.